**Which evaluation produced this denial?**

Each denial in Inference hooks (Claude Enterprise only) has an `inference_hooks_request_denied` compliance activity, and that record can carry an identifier chosen by your AI security server, the service that returns verdicts to Anthropic. A value such as `scan_01HXPT4R9V` fits: it is opaque, stays within the 50-character maximum, and uses only characters from `[A-Za-z0-9._:/-]`. An excerpt of the prompt or a person's name doesn't belong there, since request content and personal data must stay out. The identifier is hidden from the end user and may be null. Send it in the verdict's `reference_id` field.